A web developer at a small agency set up an endpoint to receive updates about background transcription jobs. His handler first turns each incoming request into an object, then checks the signature, and the check is not working as he expected.

The order of those two steps is a known trap. The Scribe Transcription Pipeline use case in the partner-built Zoom plugin for Claude (anthropics/knowledge-work-plugins) lists this common failure point: "webhook signature verification implemented after JSON parsing instead of on raw body". Webhook notifications are one of the two ways, along with polling, to monitor Zoom AI Services Scribe batch jobs submitted to `POST /aiservices/scribe/jobs`. The correction is to run signature verification on the raw request body, not after it has been parsed as JSON. The use case's skill chain includes the plugin's `webhooks` skill as an optional aid for webhook hardening.